**The `advisor` roster entry of a `coordinator` (Claude Managed Agents)**

`{"type": "advisor", "model": ...}` is an entry that the `agents` roster of a `coordinator` configuration can hold in the beta Create Agent endpoint of Claude Managed Agents (`POST /v1/agents`, header value `managed-agents-2026-04-01`). It names a model that the session's primary thread may consult mid-turn. A roster allows one such entry at most, and it occupies the roster name `anthropic.advisor`. `model` must be a Claude model ID that is permitted as an advisor for the agent's own model. Anthropic recommends `multiagent_20261001` instead of `coordinator`.

```json
{
  "multiagent": {
    "type": "coordinator",
    "agents": ["<agent-id>", {"type": "advisor", "model": "<advisor-model-id>"}]
  }
}
```